After a quarterly meeting, a finance director hands the corporate secretary the deck she showed the board. The secretary wants to know how that deck becomes text in the official record.

When materials were provided, the board-minutes skill in the corporate-legal plugin of Anthropic's claude-for-legal repository tells Claude to pull the content of each discussion summary from the slides and the management presentation. The wording it gives is that the board "received and reviewed" a presentation, followed by a summary of what the presentation covered.

The secretary uploads the deck along with the agenda. For the finance item, the draft would say that the board "received and reviewed" the presentation and would then describe its coverage. The amount of discussion detail still follows the company's house format, whether that is long-form narrative, action minutes or hybrid.